**Q: What has to be true before Anthropic accepts a customer-managed key? Short version, please.**

Two things should be in place before you attach a customer-managed encryption key (CMEK):

1. The Compliance API is turned on.
2. Anthropic has approved your organization for Access Transparency, the feature that records human access to your covered content by Anthropic personnel.

If either is missing, Anthropic can refuse to attach the key. Enterprise Frontier Safeguards and Enterprise Data Controls both include the approval. Without one of those, ask your Anthropic account representative for it. Keep in mind that approval and activation are separate: being approved doesn't, on its own, turn Access Transparency on.